Kofi, a site reliability engineer, built a health-check tool that waits until five minutes after the last release and then reports error rates. Called from Claude Code in the pipeline, it fails about a minute in, well before any numbers come back.

The cause is a default: Claude Code allows an HTTP MCP server 60 seconds to start responding. A server with slow tools needs a larger `timeout` in the project's `.mcp.json`, written in milliseconds. For a `status` tool that waits up to five minutes, ten minutes is the value used:

```json
"deploy-staging": {
  "type": "http",
  "url": "https://deploy.example.com/mcp/staging",
  "headers": { "Authorization": "Bearer ${DEPLOY_STAGING_TOKEN}" },
  "timeout": 600000
}
```

This setting covers the server's other tools as well. If `release` or `rollback` can run past ten minutes, Kofi has to raise the number further.